It is easy to assume that a bucket and the workspace using it should get the same recommended region, yet Anthropic names two. For the storage bucket in Amazon S3, the suggestion is `us-east-1`. For the **AWS region** field of the workspace, it is `us-east-2`, an optional choice that avoids network transfer costs. The workspace field deserves the most care, as there is no changing it afterward. Both recommendations belong to setting up Enterprise Frontier Safeguards, a beta feature, on Claude Platform on AWS.